**Got a `verdict` line in my Claude Desktop diagnostic report after the Auto mode gateway test. Am I finished?**

Not quite. A verdict is the model provider's decision on an action in Auto mode, and a `verdict` line among the `cli_api_auto_mode_server_check` entries confirms that your LLM gateway passes the provider's review through. Two things remain. Check whether a `no_verdict` line appears as well, and if it does, deal with its `reason` first. After that, run the test again for each model that your users can select, because the provider also has to run the review for that model. Start a new session for every run, since a session writes each kind of line only once.